**Q: We run Zoom Phone across several sites. I believe the dial-by-name directory can be managed for one site at a time. Is that so?**

Yes, the Zoom Phone API has three site-level operations for this. The Phone reference in the partner-built Zoom plugin, in Anthropic's knowledge-work-plugins repository, puts them on a path that includes the site's ID:

```
GET    /phone/sites/{siteId}/dial_by_name_directory/extensions  ListUsersFromDirectoryBySite
POST   /phone/sites/{siteId}/dial_by_name_directory/extensions  AddUsersToDirectoryBySite
DELETE /phone/sites/{siteId}/dial_by_name_directory/extensions  DeleteUsersFromDirectoryBySite
```

GET lists the users in that site's directory, POST adds users to it and DELETE removes users from it. Each operation ID is the ID of the matching call on `/phone/dial_by_name_directory/extensions` with `BySite` added at the end.